Feedback on a single essay and patterns across many sessions are stored separately by Anthropic's claude-for-legal law-student plugin. One session's IRAC feedback is written to `irac-sessions/[student]/[date]-[topic].md`, and one session's writing feedback is written to `writing-feedback/[student]/[date]-[assignment].md`. Patterns that span sessions are tracked in a further file kept in both of those student folders, named `tracker.md`.